Picking the newest version in the list feels natural to the developer of a ferry-timetable assistant, whose Google Kubernetes Engine (GKE) cluster sits on 1.35. For moving self-hosted Claude Managed Agents sandboxes to the Agent Sandbox `v1beta1` API, the target is narrower than that.

The upgrade should land on 1.36.3-gke.1767000 or a later 1.36 version. There GKE serves both `v1alpha1` and `v1beta1`, which is the goal of the move's first step. From 1.37.2-gke.1325000, GKE removes `v1alpha1`, and without the move no sandbox starts.

This opening upgrade applies only to clusters earlier than 1.36.3-gke.1767000. His cluster qualifies, while one already at or past that version skips the upgrade. It is also one-way: GKE can't return to 1.35 afterwards, and 1.35 is needed to roll back to Managed Agents release 0.16.0 or earlier.